Kwame manages software for an architecture practice. He keeps a spreadsheet of what the design team should be allowed to do in Claude: which features, which admin pages, which connected tools, which models. Nothing enforces the spreadsheet.

On a Claude Enterprise plan, a custom role holds all four kinds of setting. Kwame needs Owner or Primary Owner access, or a custom role with Identity & Access set to Manage. The steps are:

1. Go to Organization settings > Roles and click "Add role."
2. Name the role and enable its capabilities on the Capabilities tab.
3. Set admin permissions on the Permissions tab.
4. Set connector permissions on the Connectors tab.
5. Set model access and a default model on the Models tab.
6. Click "Save."

He repeats this for each role in his plan, checking every tab, because the defaults for new roles are permissive.